# Questions about skipped files in `claude plugin validate`

**Why does the validator say nothing was read in my `skills` directory?**
The `claude plugin validate` command in Claude Code doesn't follow symlinks inside the directory you give it. When `skills`, `agents`, or `commands` under the plugin root or the `.claude` root is a link, you get a warning that its contents went unread.

**What does the count of skipped entries mean?**
Individual entries inside one of those three directories are links. Each is skipped, and a warning for each directory states how many skipped entries a session would load.

**I passed the linked directory directly and got an error. Why?**
Naming a `skills`, `agents`, or `commands` directory that is itself a symlink is an error, and so is naming one whose parent `.claude` directory is a symlink. Nothing in it gets checked. Give the command the real directory:

```bash
claude plugin validate ./shared/skills
```

**Does the real directory's name matter?**
Yes, when the directory has no `.claude-plugin/marketplace.json` or `.claude-plugin/plugin.json`. A directory called `skills`, `agents`, or `commands` has its own files checked. One called `.claude` has those three subdirectories checked. For every other name, the validator looks for the three directories under a `.claude` inside it.

**Is the `SKILL.md` at my plugin root checked?**
No. A run against a plugin directory leaves a root-level `SKILL.md` unchecked.

**Why is there a warning about `CLAUDE.md`?**
In a plugin run, a `CLAUDE.md` at the plugin root isn't read, and the validator warns about it.